**I switched models with `/model` in Claude Code just to try something, and now my new sessions start on that model too. I thought slash commands were temporary?**

Mostly they aren't. Commands you run inside a Claude Code session tend to save your choice. A change made in `/config` is written to your settings files, and a model picked with `/model` becomes your default for new sessions, which is what happened to you.

When you want a switch that lasts only for the current session, run `/model` and press `s` on the row of the model you want. To undo the earlier change, select your usual model with `/model` so it's saved as the default again.